**Q: Our admins hand out access to everything through Azure roles. Does Claude in Microsoft Foundry fit that model, or is it keys only?**

It fits. Besides API keys, Claude in Microsoft Foundry accepts Microsoft Entra ID tokens, so you can control access with Azure role-based access control (RBAC) and connect it to your organization's identity management. Setup has three steps:

1. Turn on Microsoft Entra ID authentication for the Foundry resource.
2. Get an access token from Entra ID. The Azure CLI command `az account get-access-token` is one way.
3. Send the token with each request:

```text
Authorization: Bearer {TOKEN}
```

The endpoint format is the same as with keys: `https://{resource}.services.ai.azure.com/anthropic/v1/*`. You need an RBAC role on the resource, such as **Foundry User** or **Cognitive Services User**. For Claude Mythos models, use Entra ID tokens.